# Capacity planning note: what message threads change and what they leave alone

Our tutoring app holds conversations of sixty turns or more with Claude, and engineering plans to turn on message threads. This note is for whoever forecasts spend and throughput.

**The mechanism.** A message thread is a beta option of the Claude Messages API. The app adds one field, `thread`, to its existing `POST /v1/messages` call and sends the beta header `message-threads-2026-08-12` on each request of the thread. Responses keep the ordinary message format. The server holds the conversation for a short time, which lets later requests contain only what is new.

**Expected gain.** Without a thread, turn sixty uploads the whole conversation, and the API validates and tokenizes all of it again. A thread avoids that repetition. Request bodies stay small, and time to first token, the wait before the reply begins, stays lower and steadier as the conversation lengthens. Long chats like ours and agent tool loops are the workloads that threads are meant for.

**Forecast lines that stay put.**

| Line | Effect of a thread |
| --- | --- |
| Pricing | None |
| Rate limits | None |
| Prompt caching | None is done for us |

A smaller upload should therefore not be entered as a lower bill or as extra rate-limit headroom.

Caching deserves its own ticket. Server-side storage of a thread is not a prompt cache, and the developer still decides where cache breakpoints go, as in a request without a thread. Some caching limits differ under threads, so engineering should review those limits against our current breakpoints before launch.